**Q: Besides the end-to-end encryption, what stops a stranger from using my MCP tunnel or calling my tools?**

Two further layers, each independent of inner TLS (the encryption from Anthropic's back end to your proxy), protect every request through an MCP tunnel on Claude Platform (research preview).

- **Outer mTLS with IP validation.** Mutual TLS runs between Anthropic and the transport provider, Cloudflare. It keeps unauthorized clients from reaching the tunnel at all.
- **OAuth on each MCP server.** Traffic that has already authenticated to the tunnel could still attempt tools it shouldn't use. OAuth on each Model Context Protocol server guards against that unauthorized tool use.

Configuring OAuth on those servers is your organization's responsibility.